**Scheduled exports as a way to connect a business tool**

Anthropic's small-business plugin, kept in the GitHub repository anthropics/knowledge-work-plugins, includes a skill called build-connector. Its file `discovery.md` tells Claude how to find a way to connect to a tool that a business owner names, searching in a fixed order. Claude's native connectors come first, Zapier second and a documented API third. The fourth step is checking for a scheduled export, an option the guide describes as "Underrated and often the best answer."

A scheduled export is a report that a system emails, or a CSV file that it drops, on a daily, weekly or monthly timetable. Many systems can do this, according to the guide. Its illustration is an owner whose need is "pull work orders each morning." An export delivered into a watched inbox meets that need with almost nothing to break. Claude has nothing to connect on its side, since the owner sets the export up in their own settings.

The guide lists four places where the feature tends to be found: reporting settings, scheduled reports, subscriptions and automated delivery.

On quality, `discovery.md` is emphatic: "This is not a lesser option." No tokens can expire, no rate limits apply, vendor API changes do not touch it, and nobody sends a per-task bill. When data is needed once a day, the guide judges an export often strictly better than a live integration. It also names two weaknesses, which are latency and a quiet failure mode. The setup and a staleness check are covered in section 3 of the skill's `paths.md`.